The administrator of a company's Slack workspace is asked to invite a new briefing bot into several channels. He assumes it can only ever post to the one channel chosen for its output. The bot comes from the daily-brief quickstart for Claude Managed Agents.

That assumption is not enforced by permissions. In this quickstart, Slack posting is limited by channel membership, not by scope. The bot token can post to any channel the bot is in, and the bot has to be in the source channels to read them, so it is able to post there too.

The agent's run steps tell it to post only the brief and only to the destination channel, but that is a prompt rule, an instruction rather than a technical limit. The README's advice is to keep the bot out of channels it does not need, so the administrator invites it only where required.